Priya writes a small Python script to glance at her company's Claude Console members before a meeting. She passes `limit=100`, expects a short printout, and watches the terminal scroll through the entire organization.

The cause is how the Anthropic Python SDK handles Admin API list calls: iterating one fetches every page automatically. To look at only the first few results, she caps the loop herself with `itertools.islice`:

```python
from itertools import islice
import anthropic

client = anthropic.Anthropic(profile="admin")

for user in islice(client.beta.organization.users.list(limit=100), 10):
    print(user.email, user.role)
```

This prints ten members and stops. The Admin API's `client.beta.organization` namespace needs `anthropic>=1.1.0` and an admin credential. Here that credential is an OAuth token with the `org:admin` scope, created with `ant auth login --profile admin --scope org:admin`. The Admin API isn't available for individual accounts.